An engineer at a small startup has saved his agent's configuration, defined a sandbox and uploaded a file, yet he still has no running container to work in. The three pieces exist separately.

In Claude Managed Agents, the resource that joins them is a session. Creating one binds the agent (the reusable model, prompt and tools config) to the environment (the container template), mounts the files and starts a fresh container. In the Anthropic Python SDK, with `agent`, `env` and the uploaded file `f` returned by his earlier calls:

```python
session = client.beta.sessions.create(
    environment_id=env.id,
    agent={"type": "agent", "id": agent.id, "version": agent.version},
    resources=[
        {"type": "file", "file_id": f.id, "mount_path": "calc.py"},
    ],
    title="Get the tests green",
)
```

The environment is passed as a plain ID, while the agent is passed as an object carrying both its `id` and its `version`. The mounted file appears read-only at `/mnt/session/uploads/calc.py`.